Bare mode in Claude Code, entered with the `--bare` flag or the environment variable `CLAUDE_CODE_SIMPLE=1`, changes the default for system prompt recording. Recording is the step where Claude Code saves the prompt from a conversation's first request and reuses it later. Outside of cloud sessions, bare mode leaves that step off, and it comes on only when `--system-prompt-snapshot on` is passed.

```bash
claude --bare --system-prompt-snapshot on
```